Omar set up a typed shortcut in Claude Code for his commit format, and it works when he remembers it. Late in the day he tends to just write "commit these changes," and the format he wanted never gets applied.

His shortcut is a slash command, and slash commands in Claude Code have to be typed explicitly. A skill carries no such requirement. It is a `SKILL.md` file with a name, a description, and instructions, and Claude applies it automatically when it recognizes the situation. Omar writes his commit format as a skill and gives it a description about writing commit messages. Claude compares his plain request with that description and activates the skill when the two match, without Omar typing any command.